**My question is under ten words, but I attach a tool. Can I see what the whole Claude request weighs, in Python?**

Yes. Pass your client tools in the `tools` list of `client.messages.count_tokens`, each with `name`, `description` and `input_schema`:

```python
client = anthropic.Anthropic()

response = client.messages.count_tokens(
    model="claude-opus-5-6",
    tools=[
        {
            "name": "get_weather",
            "description": "Get the current weather in a given location",
            "input_schema": {
                "type": "object",
                "properties": {
                    "location": {
                        "type": "string",
                        "description": "The city and state, e.g. San Francisco, CA",
                    }
                },
                "required": ["location"],
            },
        }
    ],
    messages=[{"role": "user", "content": "What's the weather like in San Francisco?"}],
)

print(response.json())
```

On `claude-opus-5-6`, this one `get_weather` tool plus the short question returns `{ "input_tokens": 403 }`. Server tools other than the advisor tool can't be counted this way and return an error.